A team building on Claude in Go, Java, PHP, or Ruby can get automatic handling of tool calls, just as a team working in Python, TypeScript, or C# can. Anthropic's SDKs for all seven of these languages include a helper that runs tools when Claude calls them and manages conversation state. The helper is the tool runner, which has beta status.